`Base64ImageSourceMediaType::Png` is the media type passed to `ImageBlockParam::from_bytes` for a PNG image in Anthropic's beta Rust SDK for the Claude API. The bytes themselves stay raw, because the SDK does the base64 encoding. The image block and a text block can share one user turn:

```rust
let turn = MessageParam::user([
    ImageBlockParam::from_bytes(bytes, Base64ImageSourceMediaType::Png).into(),
    ContentBlockParam::text("Describe this chart."),
]);
```

A PDF is handled by `DocumentBlockParam::from_pdf_bytes(bytes)`, also without manual encoding.